**Gathering one round's tool outputs in Python for the Claude API**

To prepare answers for every tool a Claude response requested, start the round with an empty list, walk through `response.content`, and skip any block whose type isn't `"tool_use"`. For each match, execute the tool through your own `run_tool` function and add an entry tagged with the block's ID.

```python
tool_results = []
for block in response.content:
    if block.type == "tool_use":
        result = run_tool(block.name, block.input)
        tool_results.append({"type": "tool_result", "tool_use_id": block.id, "content": json.dumps(result)})
```

All of these lines sit in the body of the `while` loop, so each round gets a new `tool_results` list.